An operations associate at an advisory firm receives a draft plan that buys one mutual fund and sells a municipal bond ETF, and he wants to know what must be verified before anyone trades. The portfolio-rebalance-review skill in Claude for Financial Advisors builds both warnings into its execution feasibility check, which runs before the plan is finalized. For a mutual fund, the skill has Claude flag that the order is subject to the fund's minimum and to its daily cutoff for net asset value (NAV). Claude tells the advisor to confirm both with the custodian or the fund company and does not assume a number for either. For less-liquid ETFs, which the skill lists as international, high-yield and muni, Claude flags that the premium or discount to NAV should be checked at the time of trade.